# Comparing upgrade targets for conversations already in progress

When live Claude API conversations move to a newer model, their stored `thinking` blocks stay useful only if the new model reads them. Unreadable blocks are dropped from the request, which still succeeds. Four candidates compare as follows, on any platform that offers both models involved.

| Target | Reads thinking from |
|---|---|
| Claude Sonnet 5.6 | Claude Opus 5.5, Claude Sonnet 5.5, Claude Haiku 5.5, Claude Opus 5, earlier Opus, Sonnet and Haiku models |
| Claude Opus 5.6 | everything in the row above, plus Claude Sonnet 5.6, Claude Fable 5.2 and Claude Mythos 5.2 |
| Claude Fable 5.2 | Claude Mythos 5.2, Claude Fable 5.1, Claude Mythos 5.1, Claude Fable 5, Claude Mythos 5, Claude Opus 5.5, Claude Sonnet 5.5, Claude Haiku 5.5, Claude Opus 5, earlier Opus, Sonnet and Haiku models |
| Claude Mythos 5.2 | Claude Fable 5.2 and the same earlier models |

Conversations that began on Claude Fable 5.1 or Claude Mythos 5.1 therefore fit the last two rows.

Evidence differs by row. On 2026-11-25, on the Claude API, Claude Fable 5.2 read blocks from Claude Fable 5.1, Claude Opus 5.5, Claude Sonnet 5.5, Claude Haiku 5.5 and Claude Opus 5, with `input_transformations` equal to `[]`. The reverse did not work: those five models returned 200 and dropped Claude Fable 5.2's blocks as `model_binding_mismatch`, which matters for a rollback plan. The behavior of Claude Opus 5.6 and Claude Sonnet 5.6 has not yet been observed directly.

One property does not separate the candidates. All four enforce the *prefix check*, which requires the history before a replayed block to be unchanged, on every account. A client that edits old messages has to deal with that whichever of the four it picks.